**Q: What's `eval_metadata.json` for, and can I count on it carrying over to my next iteration?**

It describes a single test case, and you can't assume it carries over. The skill-creator skill in Anthropic's `anthropics/claude-plugins-official` repository has Claude write one per test case, with `eval_id`, `eval_name`, `prompt` and `assertions`, which can be empty at first:

```json
{
  "eval_id": 0,
  "eval_name": "descriptive-name-here",
  "prompt": "The user's task prompt",
  "assertions": []
}
```

Each eval gets a descriptive name based on what it tests, not just "eval-0", and that name is used for the directory too. If an iteration uses new or modified eval prompts, these files must be created for each new eval directory.